**AGENTS.md in place of CLAUDE.md**

AGENTS.md is a markdown file of project instructions written for AI coding agents, and Claude Code can load a project's AGENTS.md files in place of CLAUDE.md, its own persistent instructions file. Claude reads AGENTS.md as the project instructions when the repository has one and no CLAUDE.md. Reading it directly requires Claude Code v2.1.277 or later. Some sessions can't read `AGENTS.md`, and in those you import it from a `CLAUDE.md` instead.